**Data modeling note: storing Slack channels for a multi-language Claude Tag client**

Several of our services call the Claude Tag API, the beta interface for managing Claude Tag in Slack that is open to Claude Enterprise organizations only. They will share one table of channels.

**Two columns per object.** In request bodies and responses, `slack_channel_id` is the API's own `id` (it starts with `slch_`), and `slack_workspace_id` likewise starts with `slws_`. The IDs that Slack issued are nested, as `slack.channel_id` and `slack.workspace_id`. We store both kinds, in columns whose names say who issued them. Claude Platform workspace IDs (`wrkspc_`) are unrelated and get no column.

**Constraints on the Slack-issued columns.** The API answers `400` to a Slack ID, in a query parameter or under `slack` in a body, that breaks any of these rules, so the table enforces them:

- The first letter is `C` or `G` for a channel, and `T` for a workspace or `E` for a Grid.
- Everything after it is a capital letter or a digit.
- The length is 32 characters or fewer.

**Names in each SDK.**

| SDK | Namespace | Channel and workspace fields |
| --- | --- | --- |
| Base spelling | `client.beta.organization.claude_tag` | `slack_channel_id`, `slack_workspace_id` |
| Java | `client.beta().organization().claudeTag()` | `slackChannelId`, `slackWorkspaceId` |
| PHP | `$client->beta->organization->claudeTag` | `slackChannelID`, `slackWorkspaceID` |
| C#, Go | `client.Beta.Organization.ClaudeTag` | `SlackChannelID`, `SlackWorkspaceID` |

TypeScript reaches the endpoints at `client.beta.organization.claudeTag`, and Rust at `client.beta().organization().claude_tag()`. Reviewers should watch the ending of the field names, which is `Id` in Java but `ID` in PHP.